**Unknown prompts and bad cursors in MCP**

A Model Context Protocol (MCP) client on version 2026-07-28 might ask for a prompt by an unknown name, omit a prompt's required arguments, or send a pagination cursor that is invalid or has expired. All of these count as request parameters failing validation. Example messages are `"Unknown prompt: invalid_prompt_name"` and `"Invalid cursor"`. Each case uses JSON-RPC code `-32602`, the same code as an unknown tool name, and the error type is `InvalidParamsError`.